**`claude_code_key_creator_not_member`**

`claude_code_key_creator_not_member` is one of the error codes listed for the Claude API's Retrieve Message Batch results endpoint, `GET /v1/messages/batches/{message_batch_id}/results`. That endpoint normally streams the results of a Message Batch as a `.jsonl` file, one JSON object per request. When it returns this error, the HTTP status is 400 and the code appears in the response body as the value of `error.details.error_code`.